A company's knowledge is often spread over chat, documents and email. Someone who wants to query tools such as Slack and Microsoft 365 together, without opening each one, can do so in Claude through a dedicated sidebar project that arrives already configured for that job. The project is named "Ask Your Org", and the feature behind it is called enterprise search. Access depends on the plan: it is offered to Claude for Work users, on either Team or Enterprise.